The Descript plugin for Claude can add background music and sound effects to a video or podcast. Its listing in the Claude marketplace gives three examples: putting music in the intro, lowering that music when speaking starts, and adding stock sound effects. Descript is an editor that the user directs by describing to Claude what they want.